`kubectl create configmap` builds the trust store for a first custom certificate authority on self-hosted Claude Managed Agents with Kubernetes. It applies only when `server.trustedCA.configMapName` isn't set yet:

```bash
kubectl -n cma-server create configmap cma-trusted-ca --from-file=ca.pem
```

Afterward, set `server.trustedCA.configMapName` to `cma-trusted-ca` and restart the server. If the value is already set, add the certificate to that ConfigMap's `ca.pem` instead.